Claude Cowork, Anthropic's agent for the desktop, can carry context across spreadsheets and slide decks within a single workflow. That ability comes with a condition: Anthropic's April 2026 article describes it for Claude Cowork when paired with two other products, Claude for Excel and Claude for PowerPoint.